# Checklist: preparing a cluster for the cma-dispatcher claim path

On the claim path (`-claim-mode sandbox_claim`), `cma-dispatcher` creates a SandboxClaim for each CMA session, and the pod authenticates with a projected service-account token. Its preflight checks include the items below.

**APIs and pool**
- `agents.x-k8s.io/<version>` serves `sandboxes`.
- `extensions.agents.x-k8s.io/<version>` serves `sandboxclaims`, `sandboxtemplates` and `sandboxwarmpools`.
- The SandboxWarmPool's `sandboxTemplateRef` names the SandboxTemplate under inspection, because session pods are built from the pool's template. (The direct path drops this check and needs only `sandboxes` and `sandboxtemplates`.)

**Isolation**
- The template's `runtimeClassName` resolves to a RuntimeClass with handler `runsc` or `gvisor` (gVisor), or a Kata handler.
- The template, as the cluster stores it, carries `networkPolicyManagement: Unmanaged`.
- The namespace carries `pod-security.kubernetes.io/enforce: restricted`.

**Token handling**
- `shareProcessNamespace` is unset or false, and `automountServiceAccountToken` is `false`.
- There is a `worker` container, and a `fetch` container that mounts the projected token volume.
- No container reads a Secret of type `kubernetes.io/service-account-token`.
- No container other than `fetch`, init containers included, mounts the token volume or the CA under any volume name, or sets `CMA_DISPATCHER_URL`, `CMA_SA_TOKEN_FILE` or `CMA_CA_FILE`.

**Network, tested by hand**

The network policy enforcement check is not implemented in this version. It fails unless `-skip-network-probe` turns it into a warning. Confirm these yourself for a sandbox pod:
- Another sandbox pod is unreachable.
- `169.254.169.254` is unreachable.
- The cluster's API server is unreachable.
- The dispatcher is reachable at the `-service-host` value.